`.parse(` is a search signal in an `anthropic` Python SDK 0.x to 1.x upgrade, but only when the call passes `stream=`. The pattern being looked for is `messages.parse(stream=...)`. A search on the word parse can also bring up code that has nothing to do with the SDK, pydantic's `.parse_obj` being one example, and such matches are left unchanged.